**I budgeted my Claude Haiku 5.5 batch job at a flat $0.05 per million input tokens. Some prompts are around 150,000 tokens. Is my estimate off?**

Yes, for the long prompts. Claude Haiku 5.5 has two price tiers on the Batch API, Claude's asynchronous processing option, and prompt length decides which one a request pays:

| Prompt length | Batch input per million tokens | Batch output per million tokens |
| --- | --- | --- |
| Up to 100,000 tokens | $0.05 | $0.25 |
| Over 100,000 tokens | $0.25 | $1.25 |

Your 150,000-token prompts pay $0.25 for input and $1.25 for output. Each request is priced on its own, and its prompt length counts all input tokens, including cache reads and cache writes.